The five rings of Anthropic's "Build a tool-using agent" tutorial are five complete programs for the Claude API, each adding exactly one concept to the ring before it. Together they build an agent that manages a calendar. Ring 1 makes a single hardcoded tool call. Rings 2 through 4 write the agentic loop (call the API, run the requested tools, repeat) by hand, and Ring 4 adds error handling. Ring 5 swaps that loop for the SDK tool runner. No ring depends on code from an earlier one.